**What do I actually get back when Claude builds my portfolio? A mockup?**

And if I dislike the colors, am I stuck editing code?

**Answer:** You get a complete page, not a mockup. Claude delivers the portfolio as an HTML artifact, which is the working webpage it creates in your conversation. It contains your professional information, showcases for your projects, and design choices matched to your aesthetic preferences. You can open it in any browser to see how it looks. Changes don't require you to edit code: tell Claude what you want different, whether that means adjusting the colors, changing the order of the projects, or modifying any of the text.